A stack of returned registration PDFs is easier to review as one spreadsheet, with each attendee on a row, each form field in a column, and a summary tab of totals and response distributions. To get that Excel file, the organizer uploads the completed interactive PDF forms to Claude and asks it to extract all the data, describing the rows, columns and summary wanted.